**Display fallback for `title` in MCP 2026-07-28**

`title` is the optional, human-readable field for UI and end-user contexts in the Model Context Protocol (MCP) schema, version 2026-07-28. If it is not provided, the `name` field, which is otherwise meant for programmatic or logical use, should be used for display. `Tool` is the exception: there, `annotations.title` should be given precedence over `name`, if `annotations.title` is present.